Today's Claude API spending is missing from a cost report requested at midday UTC, because costs are reported per day and the UTC day hasn't finished. Even the latest finished day may not hold its full total yet. Usage reports behave alike: the UTC minute, hour or day in progress is left out. This follows from a rule of the legacy Usage and Cost API for Claude Console organizations, which releases a time bucket only when its interval has ended.